A platform architect reads the five discussion topics of the Model Context Protocol (MCP) Security Interest Group and finds that her concern, tamper-evident records of what a tool call did, is not among them. She is about to conclude that the group will not take it up.

That conclusion does not follow. The list is the group's current discussion agenda, it is not exhaustive, and it will evolve as the group identifies new areas of interest. Absence from the list therefore does not put a subject off limits. Her subject falls under auditability and observability, which the group's charter names as in scope. To raise it, she can join `#security-ig` on the MCP Contributors Discord and add the topic when the facilitators post the call for agenda before the monthly call.